**Ownership in a scaling AI program**

Anthropic's article "Deploying AI from pilot to production" treats ownership as a problem that an enterprise AI program faces as it grows. It cites Accenture's September 2026 Tokenomics research, which found that 42% of organizations relied on shared IT and finance accountability, with no single owner responsible for AI costs and outcomes.

The article names three things that become difficult without that owner as an AI program scales: measuring success, making tradeoffs and maintaining accountability.

The guide that the article introduces, written by Anthropic with Accenture, takes up ownership in two places.

The first is at the close of each of its seven considerations for moving from pilot to production. Every consideration ends with two items addressed to two audiences. The cross-functional team receives "work out" questions. The CIO or business leader receives the ownership decisions that he or she makes before the program advances.

The second is the transition blueprint, a part of the guide that lays out three things about the move into production: what to decide, when to decide it, and who needs to own each decision.

The two figures responsible for these ideas are easy to confuse, so the attribution matters. The 42% finding is Accenture's research result. The argument about what becomes difficult without a single owner appears in Anthropic's article, and the "work out" questions, ownership decisions and transition blueprint belong to the guide that the two companies produced together.